An interface that displays a tool's arguments while Claude is still producing them needs the parsed `input` of the `tool_use` block before the block is finished. On the Claude Messages API that input streams as partial JSON strings. The streaming helpers in Anthropic's Python and TypeScript SDKs expose the parsed value incrementally. SDK helpers are one of two parsing options; the other is a library that does partial JSON parsing, such as Pydantic.